**Q: Why can I read this chat but not send messages in it anymore?** Its classic project was upgraded, and an admin later deleted the new project through the Compliance API.

**A:** The chat probably lost its cloud session. In Claude Enterprise, chats of a classic project can continue in sessions in the cloud. Upgrading the project moves most of the owner's sessions in it to the new project, and Delete project can delete some of them. A chat whose session is deleted stays, and Get chat messages keeps returning its messages. It can, however, stop taking new messages and lose content that only its session held. Removing the chat itself takes a separate Delete chat call.